An engineering manager at a logistics company runs a team of eight developers. Two of them have never used an AI coding tool, four use one casually, and two want to plan how the whole organization might adopt it. She wants one training resource that works for all of them.

Anthropic's Claude Code webinar series, headlined "From manual coding to multi-agent orchestration," is meant for users at any stage. It covers three levels. Newcomers can get started with Claude Code in an hour. Teams can scale up with agentic coding patterns. People thinking at the organizational level can learn what an advanced Claude Code implementation could look like for their company. Because the series spans all three, she can send the beginners, the casual users and the planners to the same program.